The `downloadable` flag on each Files API list entry separates an agent's outputs from its inputs in Claude Managed Agents (beta). A list scoped to one session holds the files written to `/mnt/session/outputs/` and also the files that were mounted into the session as resources. Skipping entries where the flag is false leaves the mounted files out. In TypeScript:

```ts
for await (const f of client.beta.files.list({
  scope_id: session.id,
  betas: ["managed-agents-2026-04-01"],
})) {
  if (!f.downloadable) continue;
  const resp = await client.beta.files.download(f.id);
}
```